**`content_block_stop`, `message_delta`, `message_stop`: how a paused stream closes**

`content_block_stop`, `message_delta` and `message_stop` can be the last three events of a paused stream under Resumable Messages, a Claude Platform beta. The first flags the unfinished block, and the second holds the resumption token in `stop_details`.

```sse
event: content_block_stop
data: {"type": "content_block_stop", "index": 1, "incomplete": true}

event: message_delta
data: {"type": "message_delta", "delta": {"stop_reason": "max_tokens", "stop_sequence": null, "stop_details": {"type": "max_tokens", "resumption": {"type": "available", "token": "Er0BCkYIBxgC..."}}}, "usage": {"output_tokens": 32768}}

event: message_stop
data: {"type": "message_stop"}
```